An engineering manager at a telecom carrier writes a sprint ticket: "Get us a safe place to try the transcript exporter, away from real staff chats." The assigned developer needs to know what can be done alone and what needs Anthropic.

A full sandbox for the Compliance API, the interface that returns an organization's activity events, chats, files, projects, and sessions, takes three steps:

1. Contact the company's Anthropic representative to provision a Claude Enterprise sandbox organization. On an existing Claude Enterprise organization, the primary owner can enable the Compliance API directly in claude.ai.
2. Create a Claude Console organization at `platform.claude.com`, using the same email address. This step is self-service.
3. Link the two under a shared parent. The Claude Enterprise primary owner does this in claude.ai, in the **Merge organizations** section.

Once they are linked, the developer creates keys and starts querying, following the same enablement process as in production.